**How do I know where Brand Voice saved my guidelines, and will I have to point to the file next time?**

The guideline-generation skill in Tribe AI's Brand Voice plugin tells Claude to confirm the save by giving you the full absolute path of the file. The same message says that the plugin's `/brand-voice:enforce-voice` command, used to create content with the guidelines, will locate them by itself in later sessions. The skill words the confirmation this way:

"Guidelines saved to `<full-path>`. `/brand-voice:enforce-voice` will find them automatically in future sessions."

The path points to `.claude/brand-voice-guidelines.md` inside your working folder.